Suppose a custodian and a portfolio platform report different titling for one account. That is a contradiction about present-day fact, separate from any question of what the estate plan intends, and it should be neither resolved quietly nor tucked into a footnote. The same holds for any two of the custodian, portfolio and alternative-investment platforms, and for beneficiaries as well as titling. Claude is directed to halt and put the conflict to the advisor as a blocking question under Step 4 of the estate-and-tax-brief skill in the Claude for Financial Advisors plugin.